**Reconnect**

**Reconnect** appears on a connector's row when Claude loses access to the service after it was connected. A connector links Claude to an outside app or service so that Claude can find information and take actions there. To restore that access, select **Reconnect** and sign in to the service again.